**A check to make before clicking Add for an Azure key in Claude**

Verification of a customer-managed encryption key (CMEK) won't succeed if one particular piece of metadata is missing from the Azure Key Vault key. You can catch the omission early: whether you're in the Claude Console for Claude Platform or in claude.ai for Claude Enterprise, the add-key dialog box displays the expected value for comparison. That required item is the organization tag, `anthropic-org-<ORGANIZATION_UUID>=true`, built from your lowercase Anthropic organization ID.